**What limits Claude inside a tool connected to a channel**

Ask Claude in a channel to do something in one of the team's connected tools, and your name will not be on the result; the action shows up as Claude's. The ceiling on what Claude can do there comes from an account that the admin created for Claude in that tool. Claude Tag handles every team connection this way, with Claude restricted to the permissions of its own account.